# Review comments on a Claude Desktop settings change (3P)

A colleague proposed these settings for a third-party (3P) deployment, each with a stated purpose. The comments compare the purposes with what Claude Desktop v20.10192.0 (2026-12-29) introduced.

| Setting | Proposed | Stated purpose |
|---|---|---|
| `deniedModels` | the `opus` family | block it everywhere |
| `rateChatsEnabled` | `false` | stop telemetry |
| `liveArtifactsEnabled` | unchanged | tasks are already off |
| `skillScanningEnabled` | `true` | scan skills |
| `disableNonessentialServices` | on | hide site icons only |

**`deniedModels`:** "Everywhere" overstates it. The setting turned off single models or a family in Claude Desktop, even those on the model list, and left the rest available. Claude Code in a terminal and the Microsoft 365 add-in were outside its reach.

**`rateChatsEnabled`:** This removed the Good response and Bad response buttons. The app's other events still went to the telemetry collector.

**`liveArtifactsEnabled`:** Turning tasks off isn't enough. Live artifacts, which are web pages that Claude saves, came to Code sessions on the user's computer even where tasks were off, and Claude could find, change, and make them there. Set this to `false` to turn them off.

**`skillScanningEnabled`:** Approved, with a note on scope. Security scans now covered plugins that people upload. Skills containing compiled Python or Node libraries could be saved, with a caution, and most Office files and databases stopped bringing a caution.

**`disableNonessentialServices`:** It did remove the icons in web search results and sources, which the app got from Google by each site's main domain. Connectors' widgets and other services went off with them.